The `AssumeRole` check for Enterprise Frontier Safeguards (EFS, beta on Claude Platform) has a defined scope. Run in AWS CloudTrail **Event history** in `us-east-2`, it tells you who assumed the IAM roles that your Amazon S3 bucket setup created, and the caller should be the Anthropic AWS account from your setup file. Logging what happens to individual objects in the bucket, meaning reads, writes and deletes, is an extra piece that you set up in addition to this check.